# Decision guide: what essay practice to expect from bar-prep-questions

Students using `/law-student:bar-prep-questions`, a bar drilling skill in the law-student plugin of Anthropic's claude-for-legal repository, can predict much of an essay session from a few facts about their own situation.

**Which exam are you taking?** The skill has Claude choose the prompt format from your exam and jurisdiction.

- In a state that gives the traditional UBE, expect an essay in MEE format.
- In a jurisdiction that gives the NextGen Bar Exam, expect the integrated performance task / short-answer format, modeled on the samples the NCBE has currently released.
- For a state-specific exam, California and Louisiana being examples, expect that state's essay format.

**Do you have a study schedule?** If so, Claude is instructed to tilt questions toward this week's scheduled topics, so newly covered material gets drilled.

**Should you aim for depth on one issue or coverage of all of them?** The skill's position favors coverage. It describes bar grading as a matter of competence rather than brilliance and says: "A complete, organized, accurate answer passes. A brilliant but incomplete answer doesn't."

**What should you check before submitting?** Four grading criteria apply, and each can be turned into a question about your draft.

1. Issue spotting: which issues did you catch, and which might you have missed?
2. Rule statements: is each one accurate, and is it complete?
3. Analysis: did you apply the rule to the facts, or merely restate the two side by side?
4. Organization: is the answer readable, and is it arranged in IRAC/CRAC or an equivalent structure?